A security operations manager would like her analysts to benefit from a stronger AI model, but she does not want them to leave the security platform they work in all day. One route is through that platform's vendor. In announcing the Claude Security public beta, Anthropic named six technology partners that are embedding Claude Opus 4.7 into their tools: CrowdStrike, Microsoft Security, Palo Alto Networks, SentinelOne, TrendAI, and Wiz. Anthropic said these companies are integrating Opus 4.7's capabilities into the security platforms that enterprises already run on. It described this as part of a broader push to put frontier capabilities in defenders' hands, with much of the reach coming through platforms and services partners. Her first step is to check whether her vendor is among those six.